One garden-supply retailer runs a plant-care advisor on Claude Haiku 5.5 and an order-tracking bot on Claude Sonnet 4.6. Both need a revised system prompt and tools for Claude Sonnet 5.6, and the developer wants to know when to apply them.

The answer differs by starting model, because of the prefix check: Claude Sonnet 5.6 by default rejects a returned thinking block if the system prompt, tools or messages before it changed.

- **From Claude Sonnet 5.5 or Haiku 5.5** (the advisor): introduce the changes in new conversations only, as the check extends to thinking blocks that those models wrote.
- **From Claude Sonnet 5, Sonnet 4.6, Sonnet 4.5, Sonnet 4 or Haiku 4.5** (the order bot): apply the changes while switching. If a conversation already contains blocks from a model with preserved thinking, drop the failing blocks as well.